**Fallback retry errors out on my fast mode requests**

*We send fast mode requests through the Claude SDK with the refusal fallback middleware on. The first model refuses, and then the retry fails. What should I look at?*

Check whether your fallback model supports fast mode. Client-side fallback (beta, Messages API) is SDK middleware that responds to a refusal by sending your original request to the next model in your list. The fast mode setting, `speed: "fast"`, stays on that retry: the middleware doesn't drop it when the model changes. A fallback model that lacks fast mode can therefore fail the retried request.

Compare every model in your fallback list against the requests that set `speed: "fast"`. Where a listed model lacks fast mode, the setting has to be removed from the retry.